**How do I know when to stop sending command output back to Claude?**

Watch `stop_reason`. With the Claude API's bash tool, keep running commands and returning results while it equals `tool_use`. Each follow-up continues the same conversation: the assistant's `tool_use` message comes first, the `user` message with the `tool_result` follows, and the tool stays in `tools`. In the Python SDK:

```python
client = anthropic.Anthropic()

response = client.messages.create(
    model="claude-opus-5-6",
    max_tokens=1024,
    tools=[{"type": "bash_20250124", "name": "bash"}],
    messages=[
        {"role": "user", "content": "Which directory are we in?"},
        {"role": "assistant", "content": [
            {"type": "tool_use", "id": "toolu_01A09q90qw90lq917835lq9",
             "name": "bash", "input": {"command": "pwd"}}]},
        {"role": "user", "content": [
            {"type": "tool_result", "tool_use_id": "toolu_01A09q90qw90lq917835lq9",
             "content": "/tmp\n"}]},
    ],
)
```

The reply either requests another command for the same session, which starts the next round, or completes the answer.